The four beats of Claude Managed Agents onboarding run in this order:

1. Describe: the user says what the agent should do and what starts it.
2. Agent: the agent config (tools, skills, model, system prompt) is drafted and proposed.
3. Environment: the sandbox is configured.
4. Session: the agent is set up for a live test run.

The `/claude-api managed-agents-onboard` interview follows this arc, and the Console quickstart has the same sequence.